Sofia maintains the automated tests for a video streaming service. Some of them go red on Monday and green on Tuesday, others are red all week, and her colleagues have started shrugging at both kinds in the same way. She wants the two groups told apart in the team's Qase project.

That separation is the job of `analyzing-test-flakiness`, part of the Quality Supervisor plugin in the Claude marketplace. The listing says it finds genuinely flaky tests in a Qase project, which it defines as cases that both pass and fail, and separates them from tests that are simply broken. By that definition, Sofia's red-then-green tests qualify as flaky and her always-red tests do not. The listing says to use it when the user asks which tests are flaky, unreliable or unstable, so Sofia asks Claude exactly that.